**Reference: the files a Claude Security plugin scan writes**

Each scan by the Claude Security plugin for Claude Code places its results in a timestamped directory in the repository, named `CLAUDE-SECURITY-<timestamp>/`.

**`CLAUDE-SECURITY-RESULTS.md`** is the report for people. For each finding it gives the impact, exploit scenario, preconditions, severity, confidence and an outcome-focused recommendation. Severity is CRITICAL, HIGH, MEDIUM or LOW, assigned from exploitability and impact along the lines of the CVSS v4.0 qualitative scale.

**`CLAUDE-SECURITY-RESULTS.jsonl`** holds the same findings in machine-readable form, one JSON object per line.

**`CLAUDE-SECURITY-RESULTS.sarif`** holds them as a SARIF 2.1.0 log for GitHub code scanning, IDE SARIF viewers and other tooling that speaks the standard. The JSONL records and the SARIF log both carry a `claudeSecurityPluginFindingId`, which is designed to stay the same from scan to scan so that tooling can tell a known finding from a new one.

**`CLAUDE-SECURITY-REVISION-<sha12>.json`** is the revision stamp. It records which commit was scanned, at what effort, the severity counts and how thoroughly the run was verified. When uncommitted changes were part of the scanned tree, the filename carries `-dirty`.

**Credentials in these files.** For a hard-coded credential finding, neither the JSONL nor the SARIF log quotes the source line, because that line is the credential. File, line and symbol locate it instead. Once the files are written, an agent replaces each credential value it finds in the report, the JSONL and the SARIF log with `[REDACTED]`. This is a model's best effort and not a guarantee, so the files should be looked over before they are shared. The scan says so if the redaction fails or reports a file it could not clean.